The `write-many-pod-listings` skill belongs to the Print on Demand Listings for Etsy plugin for Claude. It writes Etsy listing text for a group of print on demand products at once, with a limit of up to 20 Printify products. Each product receives its own title and tags. The skill is intended for a seller who has many such products or a new collection.